When the ideas relevant to a conversation with an AI assistant are already laid out in a mind map made earlier, the assistant can look that map up and condense it for the discussion. Searching and summarizing existing maps in this way is a capability of the MindMeister MCP server, available after the assistant has been authorized on the user's MindMeister workspace.